Outside the Anthropic SDK, Python code passes its OpenTelemetry trace context to the Claude API itself, by adding a `traceparent` header for the active span. There is no need to compose that value by hand. One class does it, `TraceContextTextMapPropagator`, whose import path is `opentelemetry.trace.propagation.tracecontext`. Create an instance and give `inject` the dict of request headers, and the dict gains the new entry.

```python
from opentelemetry.trace.propagation.tracecontext import TraceContextTextMapPropagator

# headers is the dict of request headers for the Claude API call
TraceContextTextMapPropagator().inject(headers)  # adds traceparent for the active span
```